**Briefing: Tool-First Skills, Refinement Loops and Decision Trees**

This briefing covers three ideas from Chapter 06 of Anthropic's "The Complete Guide to Building Skills for Claude." An MCP is a connection that lets Claude call a service's tools.

**Tool-first framing.** Some skills begin with access the user already has, as in "I have Notion MCP connected." The guide says such a skill teaches Claude the optimal workflows and best practices: the user brings the access and the skill supplies the expertise.

**Iterative refinement (Pattern 3).** This pattern applies when output quality improves with iteration. The guide's report-generation sample fetches data via MCP, produces a first draft, and runs a quality check with a validation script, `scripts/check_report.py`, to identify missing sections, inconsistent formatting and data validation errors. It then enters this loop before finalizing:

```markdown
### Refinement Loop
1. Address each identified issue
2. Regenerate affected sections
3. Re-validate
4. Repeat until quality threshold met
```

The techniques named for the pattern are explicit quality criteria, iterative improvement, validation scripts, and knowing when to stop iterating.

**Context-aware tool selection (Pattern 4).** When one outcome calls for different tools in different contexts, the guide suggests clear decision criteria, fallback options, and transparency about choices. Its file-storage sample uses a decision tree on file type and size: a cloud storage MCP for large files, a Notion/Docs MCP for collaborative docs, a GitHub MCP for code files, and local storage for temporary files. The sample ends by telling the user why that location was picked.